Four kinds of review notice are documented in Anthropic's beta Compliance API: `BetaComplianceReviewNoticeKindResponseRequested`, `BetaComplianceReviewNoticeKindWarning`, `BetaComplianceReviewNoticeKindQuestion` and `BetaComplianceReviewNoticeKindActionTaken`. Code that reads notices should be ready for others too, since the reference warns, "New types can appear, so accept a type that you don't know." The type that covers these four alternatives and records what kind a notice is goes by the name `BetaComplianceReviewNoticeKind`.